**Q: I adapted the Claude Cookbook reranker, and since it ranks on summaries I assumed the final answer is written from those summaries too. Is that how it works?**

That assumption is mistaken. In the Claude Cookbook guide "Retrieval augmented generation" (July 2, 2024), summaries are what Claude reads to pick and order documents during reranking. The context string for answering the query is built from each selected chunk's `chunk_heading` and `text` fields. The Python function `retrieve_advanced` does this after reranking, wrapping every chunk in `<document>` tags:

```python
new_context = ""
for result in reranked_results:
    chunk = result["metadata"]
    new_context += (
        f"\n <document> \n {chunk['chunk_heading']}\n\n{chunk['text']} \n </document> \n"
    )
```

Each result's `metadata` therefore needs `summary` for the ranking step, and `chunk_heading` and `text` for the context string.